**How to hand follow-up work from scheduled agents to Claude Tag**

Claude Tag is Claude set up as a member of a Slack workspace. Anyone in a channel it has joined, whether a person or an agent, can tag @Claude with a request, and Claude picks it up and works on it in the thread. Shahboz Ibragimov, an Anthropic Japan business development representative, said in an October 16, 2026 post that once it is configured in a workspace there is nothing new to learn, since you tag Claude as you would a colleague. These steps follow the setup he described for the Nakama, his fleet on Claude Managed Agents.

1. Identify the items that need a further step. His examples were figuring out an upgrade path or a purchasing route, and escalating an issue to another team.
2. Have the agent post such an item to the fleet's Slack channel and tag Claude, so that it does not stop and wait for you.
3. Let Claude work the thread. It reads the conversation, checks the rules and terms that apply, lays out the options and drafts what is needed.
4. Respond when tagged. Claude tags Ibragimov when a step needs his review or sign-off.
5. Leave the waiting to Claude. When a customer or another team has to reply first, Claude sets itself a reminder for a set day, checks back then, and posts where things stand in the same thread. If someone needs a nudge, it drafts the message and tags him to send it.

Information also flows the other way in his setup. Claude posts a morning brief of product and pricing updates, and the Nakama's coordinator agent picks it up and writes the necessary changes into the knowledge base that all the agents share.